**Can I pre-approve `TodoWrite` in my command's frontmatter without the plugin getting marked `privileged`?**

Yes, provided the list stays within a small exempt set. The Claude Enterprise Plugins API reports how far a plugin version reaches in its `reach` field, and a version that isn't `remote` becomes `privileged` when any Markdown file pre-approves tools through `allowed-tools` in its frontmatter. Skills, commands, and every other Markdown file are covered.

Two cases don't count: an empty value, and a value that lists one or more of `AskUserQuestion`, `TodoWrite`, and `ToolSearch` with nothing else. Listing `TodoWrite` alone, or with the other two, is exempt. Adding any other tool name to that list meets the condition. A different condition, such as a declared hook, can still make the version `privileged`.